A team that already calls the Claude API for summaries is adding agent sessions to its podcast-production tool. One engineer starts sketching a second error parser, assuming that failures from the new endpoints will look different.

Claude Managed Agents endpoints (beta, header `managed-agents-2026-04-01`) use the standard Anthropic API error format, so one parser serves both. An error arrives as an HTTP status code plus a JSON body containing `type`, `error` and `request_id`:

```json
{
  "type": "error",
  "error": {
    "type": "invalid_request_error",
    "message": "Description of what went wrong"
  },
  "request_id": "req_011CRv1W3XQ8XpFikNYG7RnE"
}
```

There are two `type` fields. The outer one reads `error`. The inner `error.type` identifies the kind of failure, such as `invalid_request_error` with status 400 or `rate_limit_error` with status 429. The `message` describes what went wrong, and `request_id` identifies the request.